To test a community theater's rehearsal scheduler offline, its developer builds a mock server and leaves a comment above each fake route describing the real one. He wonders whether the agent, session and environment routes each treat data differently.

One comment covers all three. The scheduler runs on Claude Managed Agents (beta, header `managed-agents-2026-04-01`), whose data handling terms name these Claude API endpoints:

* `/v1/agents`
* `/v1/sessions`
* `/v1/environments`

The terms are identical across them. Managed Agents is not eligible for HIPAA, which applies to all its sub-features, webhooks among them. It is also not eligible for zero data retention (ZDR), except for self-hosted Managed Agents under Legacy ZDR. The comment above `/v1/sessions` deserves one more line: sessions are stateful resources, and transcripts persist until the developer deletes them.